Admins need to trust each http server in `managedMcpServers` before they allow file transfers in Claude Desktop on third-party (3P); Anthropic reserves the feature's settings for such setups. The reason is scope: a single setting covers all of those managed Model Context Protocol (MCP) servers at once. This holds for the setting that enables sending, `mcpFileUploadsEnabled`, and equally for the one that enables saving, `mcpFileDownloadsEnabled`.